**My Etsy draft couldn't be created and I honestly don't know what I left out. Does the Create Listing for Etsy plugin help figure that out, or will it quiz me on everything again?**

It helps, and it won't ask about everything. The `missing-facts-check` skill in Create Listing for Etsy, a plugin in the Claude marketplace, checks which facts an Etsy listing still needs before it can be saved as a draft. It then asks only for those missing facts. Your question is one of the cases it is designed for: the skill is used when a seller asks why a draft could not be created, what is missing, or what Etsy requires.